**Q: Do I really have to export the Claude Code telemetry opt-outs in my shell on every machine? I'd rather keep them in a config file.**

A config file works. All the environment variables that control Claude Code's telemetry, error reporting, feedback and surveys can be checked into `settings.json`. That includes:

- `DISABLE_TELEMETRY` for usage metrics
- `DISABLE_ERROR_REPORTING` for error reports
- `DISABLE_FEEDBACK_COMMAND` for `/feedback` reports
- `CLAUDE_CODE_DISABLE_FEEDBACK_SURVEY` for session quality surveys
- `CLAUDE_CODE_DISABLE_NONESSENTIAL_TRAFFIC` for all non-essential traffic at once

The first four take the value `1`. The WebFetch domain safety check is handled differently: its opt-out is the setting `skipWebFetchPreflight: true`, not an environment variable.